**Q: I came across something called Ordinal in the Claude marketplace. What is it for?**

Ordinal is a connector for creating, scheduling and measuring LinkedIn content for B2B (business-to-business) teams. Its Claude marketplace listing describes the underlying product as "the LinkedIn-first social media platform for B2B teams," and gives the tagline "Create, schedule, and measure LinkedIn content for B2B teams." The connector links Claude to a user's Ordinal workspace. According to the listing, Claude can then draft and schedule posts, handle approvals, set up engagement from teammates and pull analytics on how posts performed.